**Where did workflow recording go in Claude in Chrome? I can't find it anymore.**

Recorded workflows, where you perform steps in the browser and Claude learns to repeat them, are available only in the classic side panel of Claude in Chrome. If your side panel now runs as a Claude Cowork session, recording isn't offered there. You can return to the classic version at any time:

1. Open the side panel in Chrome.
2. Click the three dots in the upper right corner.
3. Select "Switch back to classic."

Once you're in the classic side panel, click the record icon in the extension panel to start teaching Claude a workflow.